**`relaunchEnforcementHours` and restart-only bootstrap settings**

`relaunchEnforcementHours` sets how long a user of Claude Desktop 1.40609.0 or later can keep working after the app prompts for a restart because the organization's bootstrap server (its configuration endpoint) changed a restart-only setting. The default is 24 hours. Restart-only settings include inference credentials, local servers in `managedMcpServers`, and, before 20.12914.0, the model list. After the window, the app blocks further use until it restarts. It relaunches on its own after two minutes with no keyboard or pointer input and no Claude task running; 20.12914.0 or later can also wait for unfinished work.